To change how much Claude does without asking partway through a Claude Code conversation in VS Code, click the control at the bottom of the prompt box, called the mode indicator. Config values appear there under readable names. The value `default` is shown as Manual, `acceptEdits` as Accept edits, `plan` as Plan, `auto` as Auto, and `bypassPermissions` as Bypass permissions. Two entries can be absent: Auto shows up only if auto mode is available, and Bypass permissions needs the extension's **Allow dangerously skip permissions** toggle.